Which argument selects an end customer's project when Python code calls Claude on Amazon Bedrock under Enterprise Frontier Safeguards (EFS)? It isn't the workspace ID argument. In the Anthropic SDK (latest version, with its Bedrock package installed), requests to `bedrock-runtime` go out as `InvokeModel` calls, and that API expects the project ID in a header. The linked user profile is passed as an ordinary argument.

```python
from anthropic import AnthropicBedrock

message = AnthropicBedrock(aws_region="us-east-1").messages.create(
    model="us.anthropic.claude-fable-5-2",
    max_tokens=128,
    messages=[{"role": "user", "content": "Hello"}],
    user_profile_id="uprof_011CZkZCu8hGbp5mYRQgUmz9",
    extra_headers={"X-Amzn-Bedrock-ProjectIdentifier": "proj_abc123def456"},
)
print(message.content)
```

The header that does the job is `X-Amzn-Bedrock-ProjectIdentifier`.